**Q: Once PR Steward gets the checks passing, it merges the pull request for me, right?**

No. PR Steward, one of the agents in Anthropic's Claude Ship, is designed not to approve or merge pull requests. Its job covers three kinds of work on a pull request: failing checks, merge conflicts and review feedback. Approval is the job of a different Claude Ship agent, Claude Approvals, which applies a policy that the team writes. What actually merges is determined by your settings and GitHub branch rules. PR Steward entered public beta with Claude Ship on November 23, 2026.